To compare two prompts for a sports-recap writer, a newsroom developer counts the characters in the agent's replies and treats the total as a rough measure of consumption. The figures are guesses, and the editor wants real ones.

Claude Managed Agents reports usage itself, on the event stream of the session (one run of the hosted agent). The event to read is `span.model_request_end`. Runtime code that already loops over events can add a branch for that type and record the usage it carries under the name of the prompt being tested.

Two details keep the record complete. The stream should be opened before the kickoff event is sent. The loop should continue until `session.status_terminated`, or until `session.status_idle` arrives with a `stop_reason` other than `requires_action`. With that branch in place, the character count can go.